Going from a one-off greeting to a conversation with Claude in Python changes only the list of messages. A first request might hold the single entry `{"role": "user", "content": "Hello, Claude"}`. A later one adds the prior turns:

```python
message = anthropic.Anthropic().messages.create(
    model="claude-opus-5-6",
    max_tokens=1024,
    messages=[
        {"role": "user", "content": "Hello, Claude"},
        {"role": "assistant", "content": "Hello!"},
        {"role": "user", "content": "Can you describe LLMs to me?"},
    ],
)
```

Both kinds of Messages API request go through `messages.create` in the Anthropic Python SDK.